A command such as `time -p make build` went back to raising a prompt in Claude Code after having been denied. The denials came from a change in version 2.1.268, which checked Read and Edit deny rules on Bash lines the permission checker can't analyze (`eval` and `env -C` are the examples Anthropic's changelog gives). Prompting returned when that check was reverted in Claude Code 2.1.273.